**Q:** Stable and beta versions of an API usually mean near-duplicate code. I gather anthropic-sdk-rust would rather write the duplicate out than generate it with a macro. True?

**A:** True, though generics come first. In Anthropic's Rust SDK, stable and beta share one generic type, whose type parameter never has to be written. What cannot be generic is written out twice, and a long beta copy goes in a `beta.rs` beside the stable code. The repository's CLAUDE.md says that new code does not use a macro for this, and that it has no `macro_rules!` where plain code will do. The stated reason is that users read the code.